An inventory-forecasting service serves its dashboard from `app.example.com` and handles sign-in callbacks on `auth.example.com`. The developer listed the dashboard as the homepage and expected the callback to count as the same site, since both names end alike.

For a Linked billing app in the Claude Platform OAuth beta, the app's domain comes from its homepage, and a proven domain reaches only itself and its subdomains. These two hosts are siblings, so a homepage on `app.example.com` leaves the redirect URI on `auth.example.com` uncovered.

The fix is to move the homepage up a level to `example.com`, which covers both hosts. In the Claude Console, the homepage is set on the app's **Appearance** tab or in the **Prove your domain** step of the checklist. Organizations with invoiced billing prove no domain, and the redirect URI rule doesn't apply to them.